A client of an interior-design app types "nothing in leather, please" while the assistant is browsing sofas. Claude Sonnet 5.5 replies that a catalog result contained text posing as a message from her and asks her to confirm it. On another run it ignores the request.

The model has probably mistaken a genuine message for indirect prompt injection: malicious instructions that arrive through tool results or other content it reads during a task. Claude Sonnet 5.5 is trained to resist these, and two placements of real user text can set off the reaction. One is inside a `tool_result` block. The other is a mid-conversation system message placed directly after a tool result.

The developer should check where the client's words were put, then deliver them as a user turn: a text block after the last `tool_result` in the same user message.